Stamp collectors upload whole album pages, and an app marks the tiny postmark dates on each stamp. Claude's boxes find the stamps well enough but drift on the dates. Small elements lose precision when Claude downscales a large image, and there are two remedies. One is a model on the high-resolution tier, whose limits are 2,576 px per side and 4,784 visual tokens, against 1,568 px and 1,568 tokens on the standard tier. The other is to cut out the region of interest and send only that crop. Claude's coordinates then start at the crop's top-left corner, so the app adds the crop origin back, here in Python for a crop small enough to avoid resizing:

```python
page_box = [x1 + crop_x, y1 + crop_y, x2 + crop_x, y2 + crop_y]
```

Claude's spatial reasoning has limits with either approach. Draw sample boxes and inspect them before running entire collections.